An office manager at an architecture firm looks after a dozen software subscriptions alongside the firm's counsel. Checking renewal dates by hand keeps slipping, and she wants a regular notice of upcoming ones posted where the team will see it.

The Commercial Legal plugin for Claude includes renewal-watcher, a scheduled agent that checks the renewal register, the list of tracked renewals, and posts what is coming up. It runs weekly by default. The agent posts to the channel named in this file:

```
~/.claude/plugins/config/claude-for-legal/commercial-legal/CLAUDE.md
```

To know where the notices will appear, she looks at which channel that file names. The agent fits one of the plugin's stated aims in its Claude marketplace listing, which is tracking renewals and cancel-by deadlines before they are missed.